**Q: I'm new to the QuickDesign CLI. I want to point it at a company's website and get their look and feel back. What commands do that?**

The `brand` group of `@quickdesign/cli` (its README is in the quickdesign folder of anthropics/claude-plugins-community) has two commands for this.

`scrape <url>` is a synchronous scrape that returns the site's colors, fonts, logo and description.

`dna <url> [--output json|events]` runs the full Brand DNA extraction, which covers voice, audience and offer. It works via Claude and streams over SSE (server-sent events). By default it prints the final JSON. With `--output events` it emits NDJSON (newline-delimited JSON) of every frame, a mode meant for agents.

```bash
quickdesign brand scrape <url>
quickdesign brand dna <url> --output events
```